How a price target was derived is explained, under Anthropic's initiating-coverage skill, together with the discounted cash flow (DCF) assumptions, the reasoning behind the comparables, reconciliation and weighting, and precedent transactions where they apply. Task 5 of the skill groups this material under Valuation Methodology. A separate requirement asks for 3-5 key drivers, with quantified opportunities, timeline, milestones and evidence from the model, under the heading Growth Drivers. Both instructions appear in the equity-research plugin of the anthropics/financial-services repository.